**Just added the PayPal plugin to Claude. How do I check that it's configured and which environment it's on?**

Use the `/setup` command, which configures the PayPal plugin for Claude. It performs three jobs: it verifies credentials, it tests the connection to the MCP server, and it shows the active environment.

The PayPal plugin is a development plugin from the Claude plugin marketplace that works with PayPal's APIs and MCP server. Its PayPal Sandbox connector connects to mcp.sandbox.paypal.com.